`MessageBatchIndividualResponse.result()` in the Anthropic Java SDK holds the outcome of one request in a Claude Message Batches API batch. It has four accessors, `succeeded()`, `errored()`, `canceled()` and `expired()`, each handled with `ifPresent`. A request that expired needs to be resubmitted.

```java
String id = response.customId();
response.result().succeeded().ifPresent(ok -> System.out.println(id + ": succeeded"));
response.result().errored().ifPresent(failed ->
    System.out.println(id + ": " + failed.error().error()));
response.result().canceled().ifPresent(canceled -> System.out.println(id + ": canceled"));
response.result().expired().ifPresent(expired -> System.out.println(id + ": expired - resubmit"));
```